Rahul, who manages identity for an engineering contractor, has compared both Okta tabs three times. The email settings look identical, and a surveyor still can't reach her Claude seat.

This is a case for Claude's Support team. For an Okta SSO/SCIM email mismatch, on Enterprise plans or Console organizations using SCIM provisioning, four situations call for Support. The first is Rahul's: SCIM and single sign-on (SSO) attributes appear identical but people still cannot access their seats. The second is needing confirmation of the email Claude recorded during SCIM provisioning for specific people. The third is cleaning up ghost accounts (wrong-email seats) or rogue free organizations. The fourth is an out-of-seats error despite available contracted seats.

Rahul's request should include his organization's domain, the surveyor's email, and screenshots of the attribute mappings. He can also ask which email Claude recorded when she was provisioned.